# Questions and Answers About MCPB Packaging

These answers draw on build-mcpb (version 0.1.0), a skill in the mcp-server-dev plugin of the anthropics/claude-plugins-official repository. MCPB refers to a local MCP server bundled with its runtime.

**What kinds of request is the skill designed for?**
It is intended for users who want to package, bundle, ship or distribute a local MCP server, who talk about .mcpb files, or who mention including a Node or Python runtime with their server. It applies as well when a server must work with the local filesystem, desktop apps or the OS and be installable without Node or Python already in place.

**My server wraps a cloud API and nothing else. Is MCPB right for it?**
Almost certainly not, in the skill's view. It points such projects to a remote HTTP server and the build-mcp-server skill, reasoning that the packaging cost is not worth paying for something that could be a URL. MCPB fits servers that must run on the user's machine: ones that read local files, drive a desktop app, talk to localhost services or use OS-level APIs.

**Which manifest version does the skill's example follow?**
It sets `"manifest_version": "0.4"`, with `$schema` equal to `https://raw.githubusercontent.com/anthropics/mcpb/main/schemas/mcpb-manifest-v0.4.schema.json`.

**What other top-level fields does that example have?**
There are `name`, `version`, `description`, `author`, `server`, `user_config` and `compatibility`. The `server` object in turn contains `type`, `entry_point` and `mcp_config`.

**How does a bundle say where it can run?**
Through the `compatibility` block, which pairs a Claude Desktop version range with supported platforms. The example reads:

```json
"compatibility": {
  "claude_desktop": ">=1.0.0",
  "platforms": ["darwin", "win32", "linux"]
}
```